**Q: My manager wants to see how much we're using Claude and what it costs. Where are the dashboards?**

The place to look depends on your organization type.

For a Claude Console organization, which is for building with the Claude API, the Claude Console has two pages that show what the organization uses and spends: the Usage page at https://platform.claude.com/spending/api-usage and the Cost page at https://platform.claude.com/spending/cost.

For a Claude Enterprise organization, which is for Claude apps such as claude.ai, open the Analytics dashboard at https://claude.ai/analytics. It shows how people use Claude.

If your manager is asking about API spend, send the two Console pages. If the question is how staff use Claude in the Enterprise organization, the Analytics dashboard is the match.